"Compliance API transcripts of Microsoft 365 sessions are now generally available" is an entry in Anthropic's Claude changelog about the Compliance API's local session endpoints and Claude for Microsoft 365 sessions in Excel, PowerPoint, Word, and Outlook. The changelog labels the entry with a product, departments, and an account type. Its product is Claude, its departments are Security and Legal, and its account type is Enterprise.